Writing `new Client(timeout: 5, maxRetries: 2)` seemed natural to a developer adding Claude to a dog-grooming appointment reminder service, but `Anthropic\Client` in the Claude API PHP SDK has neither argument.

Both settings are options inside `requestOptions:`. The constructor accepts that argument for the whole client, and `create()` and the other methods accept it per request, so one call can have settings of its own. One catch applies to timeouts: the SDK doesn't enforce the `'timeout'` option, so by itself it has no effect. A working limit is set on the HTTP client passed as `'transporter'`:

```php
use Anthropic\Client;
use GuzzleHttp\Client as GuzzleClient;

$client = new Client(requestOptions: [
    'transporter' => new GuzzleClient(['timeout' => 5.0]),  // seconds
    'maxRetries' => 2,  // the default
]);
```

For a nightly job that should be more persistent, the reminder service passes a different `'maxRetries'` in that call's `requestOptions:`.